**Q: I'm skeptical. If one prompt goes to every stakeholder group, don't you just get the same generic advice four times?**

That is not what the recorded output shows in the Claude Cookbook notebook "Basic workflows" (December 19, 2024, Python). Its parallelization example runs one prompt concurrently over four group descriptions, and each analysis followed its group's listed concerns, with prioritized impacts and recommended actions. The Employees input listed "Job security worries", "Need new skills" and "Want clear direction". The analysis covered job security concerns, skills gap and development, and strategic direction and leadership, with actions such as targeted training programs. The Suppliers analysis addressed capacity constraints, price pressures and technology transitions. This is one sample output, and the example code does not name a model version.